An engineering manager asks Lucía to show that she finished some training on testing prompts this quarter. She has been taking notes and screenshots of lessons as proof, which feels clumsy.

The Claude Academy course "Introduction to Evals" offers a completion badge. The course teaches evals, meaning tests on your own cases that give you a number to decide from, and it includes a graded quiz. Passing that quiz is what earns the badge. To prepare, Lucía works through the four main lessons, each with a short video followed by how Meridian, a fictional engineering consultancy, built and ran an eval for one prompt. She then takes the graded quiz. The course fits her if she has a working prompt that runs as a single call to the Messages API and no graded eval yet.